**Booking codes in an awkward format**

A gym's class-booking assistant passes slot codes such as `MON-0730-A` inside a nested object. The developer has explained the format carefully in words and now wants to show Claude a correct call as well.

The Claude API's optional `input_examples` field fits. It sits in the tool definition and holds an array of sample input objects, each validated against the tool's `input_schema`. A clear description remains the priority. Examples are worth considering for complex inputs, nested objects or format-sensitive parameters, and this tool has two of those.

```json
{
  "name": "book_class",
  "description": "Books a gym class slot. Use it after the member confirms a time. Slot codes are day, time and room joined by hyphens. It does not cancel bookings.",
  "input_schema": {
    "type": "object",
    "properties": {
      "booking": {
        "type": "object",
        "properties": {"slot": {"type": "string"}},
        "required": ["slot"]
      }
    },
    "required": ["booking"]
  },
  "input_examples": [{"booking": {"slot": "MON-0730-A"}}]
}
```